List API Keys is an endpoint in the Claude API's beta organization API that lists API keys. It is called with the GET method on the base path of the API keys resource. Of the six API key endpoints (List, Retrieve, Update, Enable, Disable and Revoke), it is the only one whose path has no `{api_key_id}` segment.

```
GET /v1/organizations/api_keys
```